**Claude Code: how do I wipe the current chat and start fresh?**

Use the `/clear` command:

```
/clear
```

It clears the conversation history and resets the context in Claude Code, which is what you want when you finish one task and would like to begin an unrelated one without the earlier discussion. Don't confuse it with two other slash commands. `/init` scans the codebase and creates the CLAUDE.md project file, and `/memory` opens your CLAUDE.md files for editing. Of the three, `/clear` is the one that deals with the conversation itself.